Claude enterprise search is a dedicated project, "Ask Your Org," for searching an organization's connected knowledge sources on Team and Enterprise plans. Its platform availability mirrors that of regular Claude projects. The search project is fully functional on the Claude web app, on Claude Desktop, and on Claude Mobile for both iOS and Android.